A code-auditing service at an organization with verified Claude Mythos access is preparing next quarter's spending forecast. The developer's spreadsheet still holds Claude Mythos 5.1 prices, and the service is moving to Claude Mythos 5.2 (`claude-mythos-5-2`). Much of its input is read from the prompt cache.

Claude Mythos 5.2 has lower prices on all three lines, in USD per million tokens:

| Token type | Claude Mythos 5.1 | Claude Mythos 5.2 |
|---|---|---|
| Input | $10 | $8 |
| Output | $50 | $40 |
| Prompt cache read | $0.25 | $0.20 |

Cache read prices differ by model, so the $0.20 figure belongs to Claude Mythos 5.2 and shouldn't be copied into rows for other models. After updating the rates, re-run the effort sweep, which compares effort levels, and re-baseline cost and latency on the new model.